**Q: MCP: who handles message framing, cancellation, connection lifecycle? And where's the line versus core protocol?**

Those topics belong to the Transports Working Group of the Model Context Protocol (MCP), under its "Transport Bindings" scope. That area takes in framing, delivery, request and envelope metadata, cancellation and termination, connection lifecycle, and backward compatibility. It also covers how MCP transports behave, both the ones that exist today and future ones. For the dividing line, go to the transport overview in the current MCP specification. That overview defines where a transport binding ends and core protocol semantics begin, and the group's charter relies on it for that boundary.